In the Rate Limits API, which belongs to the Claude Admin API, `/v1/organizations/rate_limits` covers the Messages API and its supporting resources at the organization level. The response holds one entry per rate limit group. Some entries are model groups, in which several Claude model versions share limits, and the others cover the Message Batches API and the web search tool. Products outside that scope, such as Claude Managed Agents, have no entries in the response.